**Worked example: looking for a flat in Da Nang with the Eno.vn plugin**

Suppose a person wants a flat in Da Nang and uses Claude Code. The Eno.vn plugin, listed in the Claude plugin marketplace, suits the job because it lets a user search eno.vn, a marketplace in Vietnam, and answer chats and offers there. It can also run an eno.vn shop, which this renter does not need.

**Signing in.** The renter signs in with an eno.vn account. There is no API key to obtain. The plugin works through an MCP (Model Context Protocol) server that eno.vn hosts.

**Searching.** The renter asks, "Find me a flat to rent in Da Nang." This request matches the find-a-rental skill, which is meant for someone who wants a place to rent. The skill covers flats, houses and rooms, and the same kind of request works for Hanoi, Ho Chi Minh City or anywhere else in the country.

**Contacting the landlord.** After picking a listing, the renter stays with find-a-rental, because the skill can also ask the landlord about a property.

**Following up.** Later the renter asks, "What is waiting in my chats?" That question belongs to a different skill, chat-and-offers, which reads a person's eno.vn conversations with buyers and sellers and answers them. If the renter wants a reply sent, chat-and-offers is the skill intended for that. It also handles offers, which it can make, counter or decline in VND, the Vietnamese dong.